Zero GUID matches leave a question open: the upload might still carry one of the organization's Microsoft Purview sensitivity labels that wasn't reported. Anthropic's list in a file frame, sent to the AI security server by the beta file checks of Claude Enterprise Inference hooks, may omit labels. It may also be empty, a case that falls under the organization's policy for unlabeled files. Both situations occur under the `sensitivity_labels.type` answer `found`, whose `labels` entries each have a `label_id`.